Claude Fable 5.1 and Anthropic's smallest model mark two limits on value in the Claude lineup. On a coding subset that both Claude Fable 5.1 and the model one tier below it largely saturate, the lower model at default effort matched Claude Fable 5.1 for a fraction of the cost. The smallest model answered knowledge questions at a fraction of that second-tier model's cost per question, with markedly lower accuracy. It fits high-volume work with checkable outputs and does not fit long agentic loops.